# Briefing: the financial model as a chart feed in Task 4

Eight of the required charts in Task 4 (Chart Generation) of the initiating-coverage skill, part of Anthropic's anthropics/financial-services repository, come from the Excel financial model built in Task 2. Going tab by tab shows what each one supplies.

**Income Statement.** The Revenue row drives chart_02, Revenue Growth. Two ratios also come from here: Gross Profit / Revenue gives chart_10, Gross Margin, and EBITDA / Revenue gives chart_11, EBITDA Margin.

**Revenue Model.** The product breakdown feeds chart_03, Revenue by Product, and the geography breakdown feeds chart_04, Revenue by Geography. Both charts are marked mandatory.

**Cash Flow Statement.** Chart_12, Free Cash Flow, is calculated as CFO (cash flow from operations) minus CapEx (capital expenditure).

**Scenarios.** The Bull, Base and Bear cases on this tab make up chart_14, Scenario Comparison.

**Across tabs.** Chart_13, Operating Metrics, combines figures from multiple tabs, namely Income Statement and Cash Flow.

The charts are drawn in Python. Step 1 of the workflow installs the tooling with one command:

```bash
pip install matplotlib seaborn pandas numpy plotly
```

The script then opens with these imports, the last two lines of which silence warnings:

```python
import matplotlib.pyplot as plt
import seaborn as sns
import pandas as pd
import numpy as np
from matplotlib.patches import Rectangle
import warnings
warnings.filterwarnings('ignore')
```

Plotly appears in the install command, although the header does not import it.